Kwame, a game developer, attaches his studio's shared tools folder to Claude Code sessions and has turned on loading of its instructions. Most of them take effect, but one rule limited to shader files never appears.

He starts Claude Code this way:

```bash
CLAUDE_CODE_ADDITIONAL_DIRECTORIES_CLAUDE_MD=1 claude --add-dir ../shared-config
```

`--add-dir` grants access to an outside directory, and the variable makes Claude Code load that directory's memory files. The set it loads is `CLAUDE.md`, `.claude/CLAUDE.md`, `CLAUDE.local.md` (private preferences), and the rule files matching `.claude/rules/*.md`. Rules that set a `paths` field, which limits a rule to matching files, are left out. Kwame's shader rule has that field, which explains its absence.

One more exception exists: the additional directory's `CLAUDE.local.md` is skipped whenever `local` is excluded from the `--setting-sources` flag.